The `ncr-writeup` skill is part of Anthropic's Claude for Manufacturing plugin, kept in the anthropics/claude-plugins-official GitHub repository, and it deals with nonconformance reports (NCRs). One of its reference files, `recurrence-and-escape.md`, covers two steps: checking whether a defect has happened before (recurrence) and notifying a customer who received a nonconforming part (escape). The skill automates both for the same reason. Everyone agrees the steps should happen, but they fall due at the moment everybody is busy, so they get skipped.